`call.isError` and `call.name` are fields on the tool calls yielded by the session tool runner for Claude Managed Agents (beta). The runner, which `client.beta.sessions.events.toolRunner` returns in the TypeScript SDK, executes allowed custom tools and is consumed as an async iterable with `for await`. `isError` flags a call that failed, and `name` identifies the tool.

```typescript
async function runTools() {
  for await (const call of runner) if (call.isError) console.error(`${call.name} failed`);
}
```

A failed call to `run_tests` would print `run_tests failed`.